**Three kinds of EFS data, so three destinations to configure per workspace?**

Two. Enterprise Frontier Safeguards (EFS) is in beta, and a workspace's **Enterprise Frontier Safeguards** card carries these settings:

1. **Sealed Safety Data storage** decides where Anthropic sends the prompts, responses, and model reasoning that it encrypts in its own format. You must set it, and the only choices are storage that you own.
2. **Safety Case and Transcript storage** decides where Anthropic sends Safety Cases and Transcripts, the readable copies of prompts and responses.

The second setting is a package. Transcripts and Safety Cases always arrive in the same bucket, so you can't split them across buckets or take one and decline the other. It's optional on Claude Platform and required on Claude Platform on AWS and Claude Models on Google Cloud (Anthropic managed).